An organization that wants to manage how its people sign in to Claude, how their accounts are provisioned, and what access each role carries has a set of controls for that job. Sign-in is covered by single sign-on (SSO) and domain capture. Provisioning is covered by directory sync, which uses SCIM, and by just-in-time (JIT) provisioning. Access by role is handled through role-based access control. Anthropic groups all of these under identity and access in Claude Enterprise.